When Managed Agents tools run in your own self-hosted sandbox, the Claude API isn't the one executing them, so look to the Anthropic SDK for their OpenTelemetry spans. The component that produces them is the environment worker in the Go, Python, and TypeScript SDKs. Each tool run gets a span, and so does each request the worker sends. All the spans belonging to a single work item sit under one parent named `anthropic.environment.work`.